An agent already sending `compact-2026-01-12` for server-side compaction needs a different beta once it starts choosing its own compaction moments on the Claude SDK tool runner (beta), the SDK's automated tool loop. It also needs a recent enough package: `@anthropic-ai/sdk` 0.127.0 or newer for `compactBeforeNextTurn()`, or `anthropic` 1.7.0 or newer for `compact_before_next_turn()`. The beta that both calls depend on is `compact-2026-09-04`. To confirm that your model and platform are covered, read the Availability list at `https://platform.claude.com/docs/en/build-with-claude/compaction-on-demand`.